Markifact's Google Analytics MCP is the component that the Google Analytics by Markifact plugin for Claude relies on to get data. According to the plugin's listing in the Claude marketplace, it pulls four kinds of reports from Google Analytics 4 (GA4): traffic, conversion, funnel and real-time. The listing also says that it audits tracking.